A developer is adding a cost preview to a document translation service built on the Claude API: users should see how large a job is before they start it. While filling in the project's table of API calls and their data handling status, he reaches the preview step, which sends the full document text just to measure it.

The preview uses token counting, at `/v1/messages/count_tokens`, which returns a message's estimated input tokens before the real request is made. Token counting is eligible for zero data retention (ZDR), with one condition: restrictions apply to Covered Models, a category of models that Anthropic defines for data handling.

His table entry should therefore read "ZDR eligible, restrictions apply to Covered Models" and not an unconditional yes. Since every counting request names a `model`, he should check whether the model he passes is a Covered Model and what restrictions follow.